The maintenance role is one of five IAM roles for retained data in the Terraform setup of a Claude Enterprise Frontier Safeguards (EFS) S3 bucket. It reads, writes and soft-deletes objects under `slab/`, `media/` and `slab-manifest/` and reads inventory reports under `inventory/`, yet it never removes an object version. The other four are:

- ingest: writes under `slab/` and `media/`.
- read: reads and lists `slab/`, `media/` and `slab-manifest/`.
- media-erasure: lists `media/` and permanently deletes object versions there, nothing else.
- verify: writes, reads and deletes test objects under `verify/`, reads the bucket configuration, and may read inventory report manifests under `inventory/`.